Memory stores attached to a Claude Managed Agents session stay hosted by Anthropic, with version history, even when the session uses a self-hosted sandbox. The Python, TypeScript or Go `EnvironmentWorker` downloads a working copy under `/mnt/memory/`, and that copy is yours for the session's duration. Permissions and isolation between sessions sharing a filesystem are your responsibility. Self-hosted sessions on Claude Platform on AWS and on Claude Models on Google Cloud (Anthropic managed) cannot use memory stores.